**Computer use on Microsoft Foundry hosted on Azure**

*Our deployment is Microsoft Foundry, the Azure-hosted kind. I've heard Foundry supports Claude Fable and Opus 5.6 for computer use. Does that include us?*

It doesn't. Those models are listed for Microsoft Foundry hosted on Anthropic, and the Azure-hosted option has a shorter list. On Microsoft Foundry hosted on Azure, the computer use tool (screenshot, mouse, and keyboard control of a desktop) is available in the Messages API for Claude Opus 5.5, Claude Opus 5, Claude Opus 4.8, Claude Sonnet 5.6, Claude Sonnet 5.5, Claude Sonnet 5, and Claude Haiku 5.5.

A single model has beta support there: Claude Haiku 4.5. Claude Opus 5.6 and the Claude Fable and Claude Mythos models are not listed for Azure hosting.